**I'm a backend engineer and want to build an autonomous agent on Claude. Which Claude Academy resource should I open first?**

Open "Get started with Claude Managed Agents." It is aimed at developers and shows how to create your first autonomous agent with the Claude API. Claude Managed Agents is a suite of APIs for building production-ready agents, where you define the tools, environments and success criteria. The guide is in the collection "Building effective human-agent teams," under the heading "Build your own multiplayer agent." An introduction titled "What is Claude Managed Agents?" is listed under the same heading if you want an overview of the product as well.